**Briefing: Chat and Cowork unified in organization analytics**

*Subject.* Members of an organization can have Chat and Cowork unified turned on. The Claude platform's organization Analytics API defines dedicated objects for the activity recorded in it, one family for users and one for connectors.

*For a user.* `AnalyticsChatCoworkUnifiedMetrics` describes one user's activity in Chat and Cowork unified on one day. It has two parts: `chat` holds chat activity, and `sessions` holds Cowork session activity. Two related objects cover what was recorded while members had Chat and Cowork unified turned on. `AnalyticsChatCoworkUnifiedChatMetrics` is for chat activity, and `AnalyticsChatCoworkUnifiedSessionsMetrics` is for Cowork session activity.

*For a connector.* The same two-part shape appears in `AnalyticsConnectorChatCoworkUnifiedMetrics`, which describes a connector's use in Chat and Cowork unified on one day. Here `chat` holds the connector's use in chat conversations and `sessions` holds its use in Cowork sessions. `AnalyticsConnectorChatCoworkUnifiedChatMetrics` (chat conversations) and `AnalyticsConnectorChatCoworkUnifiedSessionsMetrics` (Cowork sessions) cover that use under the same condition, namely that members had Chat and Cowork unified turned on when it was recorded.

*Connector data more generally.* Per-connector activity data for a given day is held in the `AnalyticsConnectorActivity` object. The dimensions for grouping connector activity are the three values of `AnalyticsConnectorGroupBy`: `"product"`, `"rbac_group_id"` and `"user_id"`.